Imagine that account A generates a conversation with Claude Fable 5.2, and account B, which has no link to A, later replays that history with the thinking blocks included. B's request succeeds, yet the API has discarded A's blocks before the model gets the input. Had B been linked to A, the blocks would have worked. Claude Mythos 5.2 follows the same rule, which is known as account-bound thinking.